**I drive Claude Code's control protocol directly. Can a single interrupt also drop everything that's queued?**

Yes, by setting `cancel_queued: true` on the `interrupt` control request. The interrupt then cancels each message that would otherwise have appeared in the receipt's `still_queued` list of pending user message UUIDs. Those UUIDs come back under `cancelled`, `still_queued` is empty, and none of the messages run.

Check for support first. Claude Code v2.1.219 and later advertises the `interrupt_cancel_queued_v1` capability in `SDKSystemMessage.capabilities`. An older CLI ignores the field and lets queued messages run as usual. The option is for clients that speak the protocol themselves, since the TypeScript Agent SDK's `interrupt()` method never sends it.